Calling the Claude API and storing the results are left to Promptfoo in the end-to-end evaluation of Anthropic's claude-cookbooks Retrieval Augmented Generation (RAG) cookbook. The functions taken from the tutorial notebook `guide.ipynb` therefore differ in a single way: they just return the prompt and make no API call. In every other respect they match the notebook's versions. These prompt functions are the 3 prompts, one per method, in the end-to-end evaluation config.